**Does the Claude API give me a choice after my code compacts a conversation? I wrote my own summarizer for a Claude Sonnet 5.6 agent and would rather not hand-edit the turns I keep.**

You have two routes. On models with preserved thinking, including Claude Sonnet 5.6, the thinking in a turn that survives your own summary or cut fails the prefix check, because the messages that came before it have been removed. One route is to delete that turn's thinking before you send the request. The other is to send `"drop_block"`. Choosing `"drop_block"` relies on the `thinking.block_binding` setting together with the `thinking-binding-controls-2026-08-01` beta in the `anthropic-beta` header, and sending the setting without the header earns a 400 error. With either route, Claude reads the kept turn without its thinking.